`~/.claude/skills/` is the directory from which local sessions in the Claude Desktop Code tab load your personal skills, the extensions that add to what Claude can do. Which computer the path refers to depends on the session type. A local session reads it on your own machine. An SSH session reads the directory of the same name from the remote host's home directory and does not read the copy on your machine.